A `/math-proof:solo` run, from Anthropic's math-proof plugin for Claude Code, keeps three files in its run directory, called DIR. `DIR/problem.md` is the authoritative text of the problem, `DIR/notes.md` holds Claude's notes, and `DIR/proof.md` is the deliverable. When the problem arrives as a file, the skill has it copied to `problem.md` byte for byte with `cp`. When it arrives as text, it is written out exactly, with nothing added, removed or reworded.